Code that reads money values from a retrieved spend limit increase request in the Claude API should expect quoted strings, going by the example response. There, `"50000"` and `"12050.5"` are strings rather than JSON numbers, and the currency is given as `"USD"`. The first value is `spend_summary.amount`, the second is `spend_summary.period_to_date_spend`, and the third is `spend_summary.currency`, all from the beta Get Spend Limit Increase Request endpoint.